**Claude Code managed settings and desktop MCP servers**

An administrator's Claude Code managed settings can contain an MCP allow list, an MCP deny list and a plugins-only setting. Claude Desktop v5.1231.0 (2026-11-10) changed MCP servers added in the desktop app, desktop extensions included, to follow those three controls in Code sessions on that computer. The MCP list of a session tells the user which servers are kept out.